**Workbooks with layered formulas and linked tabs**

A workbook can be hard to follow when one function is nested inside another, or when a summary tab draws its numbers from several other tabs. Making sense of such a file requires seeing all of it, from the individual formula to the cross-tab dependencies. Anthropic's installable product for this need is Claude in Excel (also named Claude for Excel), in which Claude comprehends the entire workbook, with nested formulas and multi-tab dependencies included.